Code keeps changing after a brand has been imported into a Claude design system, and the design system can catch up without losing its usage notes, overview text, fonts or assets. Values that changed get updated, new values get added, and any token that has disappeared from the code is listed, with Claude asking before it is removed. The way to do this is to repeat Sync from GitHub. The design systems beta is open to Pro, Max, Ultra, Team and Enterprise plans but not Free.